**Q: Short version please: what must an LLM gateway leave untouched so Claude Code auto mode's server-side checks work?**

Four items, covering both the request and the response:

- **Request:** the `safeguards` field and the `dangerous-tool-use-2026-09-03` beta value.
- **Streaming response:** `delta.safeguard_results`, found in the final `message_delta` event.
- **Non-streaming response:** `safeguard_results`, at the top level.
- **Response tool calls:** the `tool_use` IDs.

To verify, compare a logged request and its response on both sides of the gateway. If any of these is missing or has a different value after crossing it, change the gateway to pass that item through.